Somewhere around the tenth turn of long conversations, a genealogy research assistant's middleware reshuffles earlier content, and nobody can say exactly where or what it affects. With preserved thinking on the Claude Messages API, a `thinking` block holds only while its prefix (the `system` prompt, `tools`, and preceding messages) is unchanged. Running `/claude-api preserved-thinking-migration` in Claude Code, from the repository that builds the requests, investigates using the team's own traffic.

The Find step captures a few of their multi-turn sessions, diffs consecutive requests, and lists each place the code edits the prefix. The Measure step replays those sessions with `"drop_block"` and reports which conversations lose `thinking` blocks, at which turn, and why. Replays are real requests billed at the model's normal rates, so the skill states the cost and asks for approval first.